For a dog-walking app's back office, a developer is wiring up the PHP route that receives notifications about its agents. The first draft decodes the JSON into an array and trusts whatever arrives.

Those notifications are Claude Managed Agents webhooks, and the Claude PHP SDK has a method that both authenticates and parses them:

```php
$event = $client->beta->webhooks->unwrap(
    file_get_contents('php://input'),
    getallheaders(),
);
```

The order matters. Argument one is the raw request body read from `php://input`, and argument two is the set of request headers from `getallheaders()`. The method, part of the `beta` namespace, checks the signature against `ANTHROPIC_WEBHOOK_SIGNING_KEY` and then returns the typed event, which replaces the hand-decoded array. Otherwise it throws `Anthropic\Core\Exceptions\WebhookException`, so code after the call is reached only with a verified event.